**What are the cutoffs for customer scores in invoice-chase, and what counts as on time?**

The invoice-chase skill in Anthropic's Small Business plugin sorts customers into three scores based on their QuickBooks payment history for the last 12 months:

| Score | Criteria |
|---|---|
| `good-payer` | Paid on time or early in ≥ 75% of invoices |
| `occasionally-late` | Paid late in 25–50% of invoices, or fewer than 3 invoices on record |
| `repeat-late` | Paid late in > 50% of invoices |

A payment is "on time" when it was received on or before the invoice due date, so money arriving on the due date itself still counts as on time. The score then determines the tone of that customer's overdue-invoice reminder email.